**I'm writing a README for coworkers who will try the Claude API quickstarts in Java, PHP, Ruby or Rust. Which command launches each one?**

List five commands, because Java has one per build tool:

```bash
# Java with Gradle
gradle run
# Java with Maven
mvn compile exec:java -Dexec.mainClass=QuickStart
# PHP
php quickstart.php
# Ruby
bundle exec ruby quickstart.rb
# Rust
cargo run
```

The PHP and Ruby commands name their script files, and the Ruby one runs through `bundle exec`. Maven takes the main class, `QuickStart`, on the command line, while the Gradle project sets it in `build.gradle.kts`. For Rust, the code lives in `src/main.rs`. Tell Java users that they need JDK 25 or later, and remind everyone to run `ant auth login` or set `ANTHROPIC_API_KEY` beforehand.